**Measuring the application that actually ships**

Writing a fresh Claude API call inside an eval runner, instead of going through the application's own entry point, yields scores for a setup other than the shipped one, and nothing announces the difference. To make results describe the real product, route the runner through the real entry point. Then compare scaffolding, sampling parameters, model version, tool definitions and system prompt with their shipped counterparts. The aim of this diff is an eval config that matches the production config.